**The `"type"` field: command hooks and prompt hooks in configuration**

In the plugin-dev hook migration guide for Claude Code plugins, a hook is configured under an event such as `"PreToolUse"`, with a `"matcher"` such as `"Bash"` and a `"hooks"` array. Each entry's `"type"` says which kind of hook it is. A basic command hook names a command to run:

```json
{
  "PreToolUse": [
    {
      "matcher": "Bash",
      "hooks": [
        {
          "type": "command",
          "command": "bash validate-bash.sh"
        }
      ]
    }
  ]
}
```

A prompt hook takes the same place in the array with an entry like `{"type": "prompt", "prompt": "...", "timeout": 15}`, and it needs no script file.